**If a chat drops from Fable 5.2 down to Opus 5.5 partway through, I expect either a 400 or a bill for reasoning tokens Opus can't use. Which one is it?**

Neither happens. Claude Opus 5.5 can't read Claude Fable 5.2's thinking blocks (the stored reasoning from earlier turns), so the API strips them out before the model receives the request. The request succeeds, the conversation's text and tool calls stay intact, and the dropped blocks aren't billed.

There are two costs to plan for. Every turn after the switch runs on Claude Opus 5.5 without the reasoning that Claude Fable 5.2 produced. The first turn after the switch also has higher cost and latency.